**`--scope project` when adding an MCP server**

The `--scope project` option makes an MCP (Model Context Protocol) server in Claude Code shareable with your team. Without a scope option, `claude mcp add` and `claude mcp add-json` write to local scope.

```bash
claude mcp add --transport http --scope project example https://mcp.example.com/mcp
```

You can also edit the file by hand: put the entry under `mcpServers` in `.mcp.json` at the project root and commit it. A project-scoped server from `.mcp.json` shows as pending approval until the person running Claude Code approves it.